**How the k12-lesson-differentiation Skill Starts a Math Request**

These are the opening steps that `references/math.md`, the math reference of Anthropic's `k12-lesson-differentiation` skill, gives Claude before any tiered material is written.

1. **Check for Illustrative Mathematics (IM) before anything else.** Signals can appear anywhere in the conversation: the names "IM", "Illustrative Mathematics" or "IM 360"; IM terminology such as MLRs, cool-down, "Stronger and Clearer Each Time", launch-explore-discuss structure, or IM unit and lesson references; or an uploaded IM teacher guide. Once confirmed, the lesson counts as IM-confirmed throughout, and the teacher plan uses IM discourse language and structures.

2. **Decide which of four scenarios applies.**
   - Scenario A: a lesson was produced or discussed earlier in the conversation. Claude uses it directly and does not ask for it again.
   - Scenario B: the teacher uploads a lesson file.
   - Scenario B2: the teacher links a lesson by URL.
   - Scenario C: no lesson is present. Claude asks before proceeding, inviting a pasted lesson, a file, or the grade, topic and standard.

3. **Read and confirm in Scenarios B and B2.** Claude reads the file or fetched page first, then confirms grade level, subject, standard, learning objective and lesson structure.

4. **Report failures plainly.** An unreadable upload calls for a clear error and a request to re-share. When a fetch fails or returns unusable content, Claude surfaces the error and asks the teacher to paste the lesson text or upload the file. A lesson is never silently fabricated.

5. **Continue to Step 2, "Ground in standards".** Fetching a URL completes Step 1 only. Skipping Step 2 afterward is the same critical failure as skipping it for an uploaded lesson.